**Could someone paste the `-H` lines for a plain Claude Messages call from the terminal? I have the JSON ready and just want a quick smoke test.**

A basic request to `https://api.anthropic.com/v1/messages` uses three of them. They declare the body as JSON, pass your API key and set the API version:

```bash
curl -s https://api.anthropic.com/v1/messages \
  -H "Content-Type: application/json" \
  -H "x-api-key: $ANTHROPIC_API_KEY" \
  -H "anthropic-version: 2026-10-21" \
  -d '{"model":"claude-opus-5-6","max_tokens":16000,"messages":[{"role":"user","content":"Hello"}]}' \
  | jq -r 'first(.content[] | select(.type == "text")).text'
```

Export `ANTHROPIC_API_KEY` first. The `jq` filter prints the first text block of the reply from Claude Opus 5.6. You would add `anthropic-beta` for a beta feature, and `anthropic-workspace-id` for a key scoped to the whole organization (not on Admin API requests, which refuse it).